**Counting brokered token issuances without double counting**

Adding up raw `ccr_agent_proxy_anthropic_oidc_token_minted` events from Anthropic's Compliance API can overstate how many identity tokens the Claude Code agent proxy received through the Claude Tag mint broker, because a retried delivery repeats the same report. The reliable method is to take only the broker's reports, the events marked `broker_report`, and count each report once however many times it was delivered. Retries all carry the same bare UUID, found on no other kind of event, and that deduplication key is `report_id`.